Elena leads a team that is publishing its own catalog of Claude Code plugins. Since everyone will share the same set, a colleague proposes calling it "synced", and another suggests "builtin" to make it feel standard.

Neither name is allowed. Claude Code identifies every plugin as `<name>@<origin>`, where the part after `@` tells where the plugin was found. For a plugin installed from a marketplace, that part is the marketplace's name. Four other origins have fixed names: `inline` for session-only plugins, `skills-dir` for plugins saved in a skills directory, `synced` for plugins turned on for a claude.ai account, and `builtin` for plugins built into Claude Code.

Those four origin names are reserved, so no marketplace can be called `inline`, `skills-dir`, `synced`, or `builtin`. Elena picks `acme-plugins` instead, which gives ids such as `deploy-helper@acme-plugins`.